`betaManagedAgentsFileResourceParams(...)` is the method on `ResourceAddParams.builder()` that wraps a file resource for attachment to an open Managed Agents session. In the Anthropic Java SDK, its argument is a `BetaManagedAgentsFileResourceParams` carrying the ID of an uploaded file. The built `ResourceAddParams` is passed, after the session ID, to the beta method `client.beta().sessions().resources().add(...)`. What comes back is a resource object, and its `id()` has the form `"sesrsc_01ABC..."`.

```java
var resource = client.beta().sessions().resources().add(session.id(), ResourceAddParams.builder()
    .betaManagedAgentsFileResourceParams(BetaManagedAgentsFileResourceParams.builder()
        .fileId(file.id())
        .build())
    .build());
System.out.println(resource.id()); // "sesrsc_01ABC..."
```